**Glossary: thinking-off terms in the Claude Messages API**

**Thinking.** The reasoning that Claude does before it answers a request.

**`thinking.type`.** The Messages API field that switches thinking off for one request. Two values do this, `"disabled"` and `"between_tools"`. Any given model accepts one of them or neither. Once either value is present, the `thinking` object takes no other field.

**`"disabled"`.** The broader of the two values, accepted by models such as Claude Haiku 5.5 (at `high` effort or lower). Claude doesn't think at any point in the turn, so text and tool calls are all that the response holds.

**`"between_tools"`.** The narrower value, used with Claude Sonnet 5.5 (at `high` effort or lower). It removes the up-front thinking only. Progress updates continue to arrive, and they arrive as thinking blocks.

**Thinking off.** The state that either value produces on a model that accepts it, such as Claude Haiku 5.5 or Claude Sonnet 5.5. The answer or the first tool call starts immediately, and no reasoning blocks appear in the response.

**Effort.** A separate setting, with levels that include `low` and `high`, that a developer lowers for faster or cheaper responses. It keeps working when thinking is off, where it applies to the text and tool calls that Claude produces.

**`display: "omitted"`.** One of the display values in the thinking configuration. It is the right setting when the single aim is to keep thinking text away from users, a goal that doesn't call for turning thinking off.

**Managed Agents.** A Claude Platform product in which thinking is always on. Turning thinking off is available on the Messages API alone, so the option for an agent is to lower effort on the agent's model.